Archiving in the Console is the only step that clears the agents and environments created by `make apply`; until then they remain in the workspace. Everything else is removed on the host. Press Ctrl-C in each of the three service terminals, run `openshell sandbox delete` on every name returned by `openshell sandbox list --selector app=openshell-policy --names`, and remove `state/demo`, `state/ocsf`, `state/denied`, `state/audit`, `state/ledger.jsonl` and `state/environments.yaml`. Together these steps undo a run of the openshell-policy demo from anthropics/claude-quickstarts.